**Claude Desktop on 3P asks for a "tenant ID" and a "client ID" for Foundry sign-in. Which IDs does it mean?**

Both come from the Entra ID app registration that you use for signing in to Microsoft Foundry. `inferenceFoundryTenantId` is the Directory (tenant) ID of the app registration that has the Cognitive Services scope. `inferenceFoundryClientId` is the Application (client) ID of that same registration.

The keys are strings, available since version 1.9255.0, and they appear in the app as **Entra ID tenant ID** and **Entra ID client ID**. If users sign in with the default device-code flow, the registration must allow public client flows.